`top_p` and `top_k`, along with `temperature`, have to be removed from Claude API requests during a migration to Claude Sonnet 5. Setting any one of the three causes the request to return a 400 error. Sonnet-class models did not carry this constraint before, so it is new with Claude Sonnet 5. Where these parameters were used to vary style, the replacement is instructions in the system prompt that guide tone and variety.